Receptionists at a dental practice book video consultations through an internal form, and they sometimes mistype a dentist's address or fill in a field badly. The developer behind the form wants each mistake to produce a message that tells the receptionist what to correct.

Two entries in the example function `getUserFriendlyError`, from the REST API common-errors reference of the partner-built Zoom plugin in anthropics/knowledge-work-plugins, cover these cases. The function translates the numeric code in Zoom's error response into a sentence through an object called `errorMap`:

```javascript
1001: 'User not found. Please check the email address.',
300: 'Invalid request. Please check your input.',
```

The reference lists code 1001 as "User does not exist" and code 300 as "Invalid request", caused by bad JSON or a validation error. The friendly wording directs the person to the email address in the first case and to their input in the second.